Koko is a nonprofit that builds free, anonymous mental health tools, and it provides the safety plan tool that Claude links to. A safety plan is a short, personal guide for getting through hard moments. Making one with Koko takes about five minutes. The tool guides the person one step at a time, and they decide what goes in it. It is free and anonymous, and no account is needed.